**Design checklist: four needs of an on-call agent, and how Anthropic's CI team meets them**

Sachin Malhotra, who built the incident-response agent for Anthropic's Continuous Integration (CI) team, holds that an on-call agent needs memory, connections and access, schedules, and instructions. His August 2026 description calls Claude Tag, the product that puts Claude in Slack channels, the backbone of the agent.

**Can it remember what has been done?** Claude Tag holds memory across the on-call Slack channel. Claude also reacts in real time to events in that channel and others.

**Can it investigate, understand and act?** Claude Tag has its own service account and access to the tools an Anthropic CI engineer needs, such as Datadog or Grafana, set up one time by an administrator for the channel. Other relevant channels with Claude Tag as a member are watched for service alerts, configuration changes and PR updates. During triage, an orchestration agent launches executor subagents that investigate Grafana, the log store, PagerDuty, GitHub, Kubernetes and Slack incident channels through MCP Connectors. Chasing leads in parallel helps reduce MTTR (mean time to resolution), and the orchestrator synthesizes what the executors report into a SITREP (situation report).

**Does it know when to get back to work?** Routines, meaning the regular actions Claude takes, are scheduled in the on-call channel with natural language prompts. Malhotra's example is "run CI handoff every Monday at 9:00am EST."

**Does it know what to do?** Claude Tag provides the interface for per-turn instructions while an incident is under way. Standing instructions are kept separately, as markdown skills committed in a GitHub repository.